After a failed Create a version request in the Claude Platform Plugins API, the list of newer versions decides your next step. If one of those versions is yours, meaning its `created_by` is an `api_actor` with your key's `api_key_id`, go on with it. If none is yours, send the upload again. The resend carries a known risk: should the first attempt be stored after all, the plugin ends up with two identical versions.